A Claude Code session earns a place in a day's count only if it involved tool use or git activity and is associated with your Claude Enterprise organization; whether it ran locally or remotely makes no difference. A single chat message sent in Claude qualifies as well, and so does one Cowork session containing message activity or tool use. Meeting just one of these tests makes the person an active user for that day in the Claude Enterprise Analytics API.